An operations engineer publishes a new local tool server through the company's bootstrap server, which returns configuration to the app. The values take effect on managed laptops, but on other machines they wait until the user approves them.

That is the default in Claude Desktop on 3P. On a `stdio` (local command) entry in `managedMcpServers`, the fields `command`, `args`, `env` and `envHelper` require consent. A value delivered by a bootstrap server applies only after the user approves it, unless machine-scoped device management set that bootstrap server's address. The `trustBootstrapDelivery` key overrides this default.

To avoid the approval step, the engineer can have machine-scoped device management set the bootstrap server's address, or deliver the entry another way. Values set in an MDM profile, the local configuration file or the Enterprise Admin Console need no approval.